**Timeline: from switching on to the first email**

This timeline follows a self-hosted Claude Managed Agents server with default time settings. Email is set up, and an administrator, the only role allowed to do so, has turned on automatic pause. Risk detection reviews sessions and assigns risky ones a risk level.

**Monday, 3:00 PM UTC.** An administrator turns on risk detection, which starts the first check. It covers the selected agents' sessions from the last 28 days. Very large sessions are skipped.

**Monday evening.** A selected agent runs two more sessions, A and B.

**Tuesday, 6:00 AM UTC.** The daily check starts at its default time. Only one check runs at a time. It produces these results:

| Session | Created | Level | Flagged | In the email | Counts toward automatic pause |
| --- | --- | --- | --- | --- | --- |
| A | Monday evening | High risk | Yes | Yes | Yes, as it is under 24 hours old |
| B | Monday evening | Medium risk | Yes | No | No |

An older High risk session newly found by this check would be flagged and emailed too, but only High risk sessions created in the last 24 hours count toward automatic pause. A dismissed session is neither emailed nor counted.

**After the check.** The email about new high-risk sessions goes out. If risk detection pauses an agent, it sends an email for that as well.

**Tuesday afternoon.** The team, based in Tokyo, wants local times. It sets `console.timezone` (environment variable `CMA_CONSOLE__TIMEZONE`, default `UTC`) to the IANA zone `Asia/Tokyo` and applies the change. That one setting governs the zone of the daily check and of the times written in emails.